**We turned on customer-managed encryption keys. I assume all the data about our Claude Enterprise MCP tunnels is now under our key?**

Only part of it is. Your key encrypts the tunnel names and certificate authority (CA) certificates that you add while the key is active. That timing condition is part of the rule: coverage applies to what you add during the key's active period. Anthropic's key encrypts three other kinds of data: the names of your tokens, certificate fingerprints, and connector URLs. A CA certificate and its fingerprint thus fall on different sides. A certificate added while your key is active is under your key, and its fingerprint is under Anthropic's key.